**`--config` and Configure for bundled MCP servers**

`--config <server>.<key>=<value>` is an option of `claude plugin install` that sets a value for a bundled MCP server's `user_config` setting at install time, from the shell. A bundled server is one packaged as an MCPB file, and `user_config` lists the settings it needs from the user. The option requires Claude Code v2.1.285 or later and works only for a bundle packaged inside the plugin.

The other route is in `/plugin`: for a plugin from a marketplace, select it on the **Installed** tab and choose **Configure**.